Someone who can create Claude Managed Agents sessions might try to choose a profile with broader network access. The openshell-policy design in claude-quickstarts blocks this by tying profiles to environments through a mapping the operator controls, and by keeping a per-profile list of who may run there. Leaving that list empty weakens the protection, since every agent sent to the environment then runs under its profile. The list is `profiles.<p>.agents`.